# The `otlpContentCapture` key in Cowork monitoring

Cowork on Team and Enterprise plans can send OpenTelemetry events to an organization's collector. Two settings decide whether the events include content in addition to metadata: the organization-wide **Content capture** checkboxes, and `otlpContentCapture`, a managed configuration key that lives on each user's device.

An administrator deploys the key with a device management tool to the operating system's managed configuration location. Claude Desktop applies it on restart. Its value is a list of categories, and a list with nothing in it is written as the two characters `[]`. An empty string is not a substitute, since Claude Desktop treats it as though the key were absent.

The key decides alone, for the sessions that follow it, as long as the organization has no saved checkbox selection. The **Set by admin** badge on **Content capture** tells you that a selection has been saved. Without one, a session on the user's computer behaves as follows on current versions of Claude Desktop:

| Value on the device | Events carry |
| - | - |
| Not set | Metadata only |
| `[]` | Metadata only |
| A list of categories | By default, the listed content, plus model response text when `userPrompts` is listed |

On first-party deployments, some older Claude Desktop versions send user prompt text, model response text, and `toolDetails` content when the key is unset.

Versions also determine whether a setting is honored at all. The key requires Claude Desktop 1.15962.0 for a session on the user's computer and 1.22209.3 for a session in the cloud. The checkboxes require 1.26832.0 for a session on the user's computer. An earlier version ignores the setting.